**When I edit an agent in Claude Managed Agents, it overwrites the old config in place, right? Like updating a database row?**

That isn't how it works. An agent in Claude Managed Agents (beta) is a persisted, versioned config. Every update that changes it creates a new version, and each version is immutable, so the earlier config isn't rewritten.

Sessions, the individual runs that reference an agent, pin to a version at the moment they are created. Suppose you start a session in the morning and rewrite the agent's system prompt at noon. The edit produces a new version, and the morning session remains tied to the version it was created with. Note the condition on the rule: it is an update that changes the agent that yields a new version.